**Our managing director's title is wrong on one slide. Would the ib-check-deck skill treat that as something that has to be fixed before we deliver?**

Yes. A wrong title is a factual inaccuracy, and the severity classification of the ib-check-deck skill (Pitch Agent plugin, Anthropic's anthropics/financial-services repository) rates those as Critical, the level that must be fixed before client delivery. Four kinds of issue are Critical: number mismatches across slides, calculation errors, factual inaccuracies in names, titles or dates, and data that contradicts the narrative. An incorrect date is therefore Critical as well, while a variation in date format is only a Minor polish item.